**Reading one unit of agent work from top to bottom**

Overnight, a geology lab's Claude Managed Agents agent processes seismic files in a self-hosted sandbox, where the lab's own machines run the tools. A researcher wants to open a single job and see everything the worker did for it, instead of stitching log lines together.

The environment worker in the Anthropic Python, TypeScript, and Go SDKs arranges its OpenTelemetry spans that way. Each work item gets one `anthropic.environment.work` span. Under it sit a span for every tool the worker runs and a span for every request it sends.

When one of those requests delivers a tool result, the Claude API's span for that request is nested under the request's SDK span. To receive the worker's spans, the lab sets up SDK tracing in the worker's process and lets the sandbox reach its observability platform or OpenTelemetry Collector.